**Scope of a `system.message` event**

A `system.message` carries privileged system-level context to the agent in a Claude Managed Agents (beta) session. Its reach is wider than one exchange: the context applies to the turn that accompanies the event and to all turns after it. The event belongs to the group that you send to a session, alongside the `user.*` events that start and steer it. Only models that support mid-conversation system messages can take it.